Skills over MCP, the Claude feature that lets a connected MCP server supply skills (instructions for doing a task well) alongside its tools, was off by default on Team and Enterprise plans when it became generally available. An organization on either plan can turn it on. This differs from the Pro, Max, and Ultra plans, where the feature is on by default.